While debugging her request filter, Ingrid notices that the path she inspects differs from what the client typed. In Anthropic's Sandbox Runtime (srt), `request.url` in the `filterRequest` callback is a parsed URL with dot segments already resolved, so it is not the spelling. The callback's second argument carries `requestTarget` as spelled, `normalizedRequestTarget` and `requestTargetIsAmbiguous`.

She should read `requestTarget`, because while `filterRequest` is set the target goes upstream byte for byte as the client spelled it, except when `network.ambiguousRequestTarget` is `"normalize"`. A `#` and what follows it are cut off first in every mode, while `%23` is data and stays.

Several spellings do not count as ambiguous and are forwarded as spelled: `//` after the first segment, `%2F`, `;` parameters, dots in the query and an empty query.